Task budgets on the Claude API are the budget control that saves money per task, because the model sees the token budget and paces itself against it. A task budget is advisory: it steers the model and does not stop it. For that reason, verify on the actual workload that the model adheres to the budget. Task budgets are in beta, have a streaming requirement and are not available on every current Claude model.